An empty result for a brand name with accents or other unusual characters does not yet prove that the brand is missing from QuickDesign's Spy Brands library. The QuickDesign skill tells Claude to search a few spellings first, for example `flufie`, `flufié` and `myflufie`, and to conclude the brand is not indexed only if all of them return `[]`. The precaution covers a BFF backend that has not yet deployed the search fix that maps `flufie`, `myflufie` and `https://myflufie.com` to `Flufié` by handling diacritics and prefix/suffix wrapping. That fix arrived in QuickDesign v0.5.3.